Amara works half in customer support and half in product research at a software company on Claude Enterprise, so she belongs to both user groups. A survey plugin is **Not available** for Support and **Installed by default** for Research. Her administrator wonders which setting she will end up with.

She gets the plugin installed by default. When a member is in several groups with different availability settings for a plugin, Claude Enterprise applies the most permissive one, ranked in this order:

1. **Required**
2. **Installed by default**
3. **Available to install**
4. **Not available**

Hiding a plugin from one group therefore doesn't hide it from someone whose other group has a higher setting. Had Research been set to **Required**, that would apply to Amara. Group settings are chosen through **Group access…** in the plugin's menu on the **Inventory** tab or **Plugins** page.